**How do I tell which rows in the Claude for Manufacturing dataset came from M3?**

Check the source tag. In the Claude for Manufacturing plugin, every row pulled from Infor M3 has its `source_system` set to `infor_m3`. A reference to a particular M3 record takes this form, where the record type comes first and its identifier second:

```
infor_m3:<record>/<id>
```

The plugin's ERP connector file gives two examples of the pattern, one for a manufacturing order (MO) and one for a delivery:

```
infor_m3:mo/4001015937
infor_m3:delivery/4111327
```